**I always understood that `disableEssentialTelemetry` only kills crash reports and leaves analytics running. Still right?**

That describes versions before Claude Desktop 20.24353.0, where you set both `disableEssentialTelemetry` and `disableNonessentialTelemetry` to `true` to stop product analytics and Claude Code's usage telemetry. From 20.24353.0 on, in Claude Desktop on third-party (3P), setting `disableEssentialTelemetry` to `true` reaches further: the app and Claude Code send Anthropic no crash or error reports, and product analytics and Claude Code's usage telemetry stop too.

One exception applies when the Claude API is your provider. Usage metrics for your organization's own reports continue unless `disableNonessentialTelemetry` is also `true`. Turning off essential telemetry also puts you on manual support, where your team sends application logs to Anthropic.